One way to check that a valuation sensitivity table is correct is to see whether its center cell reproduces the model's implied share price. That check only works if a center exists, so the grid has odd dimensions (5×5 as standard, 7×7 at times), and if the middle headers hold the base assumptions, such as the weighted average cost of capital and terminal growth. Bold font and the medium-blue fill `#BDD7EE` make the base case visible at once. These requirements belong to the dcf-model skill, the Discounted Cash Flow builder in Anthropic's financial-services repository.